The handler checklist in the Team Chat webhook events reference of the partner-built Zoom plugin ends with items on routing and response time. A Zoom Chatbot API webhook handler should route by event type, such as `bot_notification` or `interactive_message_actions`, and by action values. It should also respond quickly, and the checklist adds "do heavy work async if needed." The plugin belongs to Anthropic's knowledge-work-plugins GitHub repository.